# Design note: prompt caching for a chat assistant with sporadic traffic

**Context.** The assistant calls `claude-opus-5-6` through the Claude Messages API with a long system prompt. Users often pause 10 to 30 minutes between messages, and time-to-first-token (TTFT) matters on every turn, including the first.

**Decision 1: use the 1-hour cache.** We set `"cache_control": {"type": "ephemeral", "ttl": "1h"}` and accept the additional cost. The 1-hour duration suits prompts reused less often than every 5 minutes but more often than hourly. A long conversation with a slow-replying user fits that pattern, as would an agentic side-agent running past 5 minutes. Two further reasons apply: the longer TTL is recommended when latency is important and follow-ups might arrive beyond the 5-minute mark, and it helps rate limit utilization because cache hits are not deducted against the rate limit.

We expect no extra speed per hit. The 5-minute and 1-hour caches have the same latency behavior, and either generally improves TTFT for long documents.

**Decision 2: pre-warm at startup.** Pre-warming places the system prompt in the cache before any user request arrives, using a request with `max_tokens: 0`. It can reduce the cache-miss latency penalty on the first interaction. Tool definitions can be loaded the same way.

**Constraints on the warm-up request.**

- Its breakpoint goes on the system prompt, the last block it has in common with user requests. A marker on the placeholder user message would tie the entry to that placeholder, and real requests would miss it.
- Its thinking configuration and `output_config.effort` mirror production. Those values become part of the rendered prompt, so differing settings can leave an entry that live traffic never reads.